A developer at a publishing house is building an assistant to look things up in a large archive of manuscripts. A teammate insists on setting up a vector index first, and she wonders whether that is the right starting point.

The teammate is proposing semantic search, which involves chunking the relevant context, embedding the chunks as vectors, and searching for concepts by querying those vectors. In its September 29, 2025 article on the Claude Agent SDK, Anthropic says semantic search is usually faster than agentic search but less accurate, more difficult to maintain and less transparent. Agentic search is the approach in which Claude loads files into context using bash scripts like `grep` and `tail`. Given those limitations, Anthropic suggests starting with agentic search and adding semantic search only if faster results or more variations are needed.